**Reading and changing the Claude Code managed settings configuration**

To see or modify the managed settings configuration that an organization has for Claude Code, a script needs no identifier, because the path /v1/organizations/claude_code/managed_settings/configuration contains no ID segment. A GET on it reads the configuration and a POST writes a change, and both responses have the type `BetaClaudeCodeManagedSettingsConfiguration`. In the Anthropic TypeScript SDK, these beta calls are `retrieve` and `update` on `client.beta.organization.claudeCode.managedSettings.configuration`.

```typescript
const { configuration } = client.beta.organization.claudeCode.managedSettings;

await configuration.retrieve({ ...params }); // GET
await configuration.update({ ...params });   // POST
```